Priyanka teaches an evening course on AI for small-business owners. One student tried a raw language model that had only been pretrained, found it poor at answering his questions, and asked what makes Claude different.

Her explanation follows a comparison recorded in the Claude Cookbook guide "Retrieval augmented generation" (published July 2, 2024, describing Claude at that time). Large language models (LLMs) are first pretrained on unlabeled text. A base model at that stage is not inherently good at following instructions or answering questions. Claude had gone through additional training and fine-tuning, including RLHF (reinforcement learning from human feedback), which made it more capable at a variety of tasks.

Since the student wants to give instructions and receive answers about his shop, Priyanka points him to Claude over a model that stopped at pretraining.